**Claude Tag API settings: optional going in, complete coming out**

`enabled`, `instructions`, `model`, `environment_id`, `guest_policy` and `reply_mode` make up the full set of settings in the Claude Tag API, which is in beta and limited to Claude Enterprise organizations. None of the six is mandatory in a request, so a call can carry any subset of them. Responses work differently: each one holds all six settings, however few the request contained.